How much can reviewing agent sessions for risk cost per day in self-hosted Claude Managed Agents, and who gets to see the figure? Spend is capped at $2,000 USD a day, measured at list prices. A `developer` or `user` who runs a check has no view of its cost, which is shown only to the `admin` role. Both rules apply to the risk detection feature.